Half of Kenji's team uses their MCP server from the terminal through Claude Code. He wants to give one tool an interactive view and worries that the terminal users will lose access, so he is considering running a second copy of the server without the view.

One server is enough. After an MCP App is added (interactive UI that an MCP server renders inside a Claude conversation), Claude Code keeps working with the server as a text-only client. With the quickstart server, he can confirm the connection:

```bash
claude mcp list
```

It shows `quickstart` connected, and the same `claude -p` prompt as before still calls `roll_dice` and reports the rolls. Claude Code doesn't render the UI. One difference does appear: once the tool returns `structuredContent`, the `tool_result` in `stream-json` output is that JSON object as a string instead of the `content` text.